**Grading a RAG pipeline with an LLM judge**

Retrieval augmented generation (RAG) gives Claude passages from a knowledge base so that it can answer domain-specific questions. Whether the final answer is right is measured by an end-to-end evaluation, and the Claude Cookbook guide "Retrieval augmented generation" (published July 2, 2024, a Python notebook using the `anthropic` library) hands that job to a second model, called the judge. In its recorded run, Claude 3 Haiku wrote the answers and Claude 3.5 Sonnet judged them.

For each of 100 questions, the judge reads the Generated Answer from the pipeline beside a reference Correct Answer and replies in XML:

```xml
<content>
<explanation>...</explanation>
<is_correct>true</is_correct>
</content>
```

The verdict in `<is_correct>` is either `true` or `false`. This two-way outcome matches the general recipe for LLM grading that appears among the guide's own evaluation answers: supply the grader with a detailed rubric and the output to be graded, have it check one against the other, and ask for "correct" or "incorrect".

Claude 3.5 Sonnet judged meaning, not phrasing. An answer that used other words, laid its points out as a numbered list instead of a sentence, or added detail still passed, provided the additions did not contradict the reference. An answer failed when it left out critical elements of the reference.

Such an evaluation is slow. With re-ranking of the retrieved documents switched on, the recorded run averaged about 6 to 7.5 seconds per question, which comes to roughly 10 minutes for the full set, and it printed running accuracy after every tenth question. A full run may hit rate limits depending on usage tier, and absolute scores will differ on current models.